"5-hour limit" is the name that Claude Code's usage limit messages have given the 5-hour usage window since version 2.1.312. The earlier wording was "session limit". In the same release, the Claude Code extension for VS Code adopted the "5-hour limit" wording as well and began showing usage limit resets as a clock time, such as "Resets at 3:10 PM".